Dmitri, who coordinates a community choir, has a calendar reminder to clean his Google Drive every month and dismisses it every month. Unsorted files and duplicates creep back.

He can put his Claude in Chrome workflow on a schedule. Claude in Chrome is the browser extension for paid subscribers, but the scheduling is done in Claude Desktop. There Dmitri sets up a scheduled task containing the same Drive-organizing prompt, adds a line asking Claude to use Claude in Chrome, and sets the task to require his computer. Claude then runs the workflow automatically and notifies him when there is something to review. One condition matters: the task works only while his computer is awake, with both Claude Desktop and Chrome open. If his laptop is asleep, the cleanup will not run.